# Questions teachers might ask about k12-lesson-differentiation

These answers describe the instructions that Anthropic's `k12-lesson-differentiation` skill, in the GitHub repository anthropics/k12-teacher-skills, gives Claude when it adapts a lesson into below, at and above tiers.

**What appears in a quick draft?**
The chat preview reads back the lesson, standard and grade in one line, then gives 2–3 bullets per tier on what changes and why. It lists each tier's actual tasks so coverage can be judged, and states in one line the shared essential question or core task and the regroup rule. Its names match the final plan's.

**Why does Claude follow the draft with an open question?**
A typed answer can contain the edits themselves, which a picked option cannot. Claude makes the edits in chat and presents the draft again.

**Do all subjects get the same treatment?**
Eight rules apply to every lesson: output structure (R1), standard scope preservation (R2), tier entry points (R3), below-level scaffolds with a density cap (R4), required pedagogical infrastructure (R5), invisible modifications (R6), within-level progressive scaffolding (R7) and scope/defaults (R8). Scaffold types, entry points and extension quality tests differ by subject.

**What if no student needs were mentioned?**
If scope was already specified and R8's pre-generation question never came up, the first response says that UDL (Universal Design for Learning) defaults were applied, meaning sentence supports and vocabulary across all tiers, and invites ELL levels, IEP goals or specific student data.

**Will the tiers reuse curriculum wording?**
No. Illustrative Mathematics or OpenSciEd materials inform only structure, scope, task context and standards alignment. Student-facing text, activity narratives, investigation prompts, comprehension questions and problem contexts are never copied verbatim, and each subject reference file has a Copyright line with details.